Two physiotherapists, Lena and Arif, are setting up a company together. Their checklist has three open points: getting matters ready for the notary, drawing up the first balance sheet, and a register entry. They ask whether Claude can help prepare any of it.

The Legistry connector in the Claude marketplace includes company formation (Gründung) for German GmbH and UG companies. According to its listing, Claude can prepare notary matters (Notar-Vorgänge), opening balance sheets (Eröffnungsbilanzen) and entries in the Transparenzregister, the transparency register. The tool list has a matching name for each:

```
create_notar_vorgang
create_eroeffnungsbilanz
create_transparenzregistereintrag
```

The listing describes this work as preparing. Using the connector requires a Legistry account with at least one company, and the listing says Claude asks the user's permission before every change, so Lena and Arif confirm each one.